**Who does the actual waiting when Claude uses the wait tool, my code or the API?** *I added it to `tools` and I'm not sure what my side has to do.*

In an async tool loop on the Claude Messages API, your loop does it by holding the call. To hold a `wait` call is to leave it unanswered until a running call finishes or the time limit passes, whichever comes first.

Two conditions must both be true: the response contains only `wait` calls, and one of your tool calls is running in the background. With nothing running, or with another tool call in the response, answer right away.

When the hold ends, send the answer to the `wait` call in the same message as any late results, which are the final results of the calls that finished.